The bucket was set up to collect safety records, yet nothing from Claude Opus 5.6 seems to arrive in it. The developer, whose insurance-quote explainer runs on Amazon Bedrock, suspects a broken permission.

There may be no fault. Enterprise Frontier Safeguards (EFS) is the beta Zero Data Retention (ZDR) offering that writes encrypted Sealed Safety Data to customer-owned storage, but on Amazon Bedrock it might not write Claude Opus 5.6 data to the bucket. Eligible customers there can qualify for ZDR on this model without a bucket.

Claude Models on Google Cloud (Google managed) behaves similarly: EFS might not write Claude Opus 5.6 data to the bucket, and eligible customers can qualify for ZDR on the model without one. Google Cloud carries an extra caution. A customer there should have the Anthropic account team confirm ZDR for Claude Opus 5.6 before relying on it, even when a bucket exists.